# Lecture notes: time as the trigger for a Claude agent

In Claude Managed Agents (beta, header `managed-agents-2026-04-01`), a *scheduled deployment* lets the clock start an agent. It holds a recurring cron schedule, and every firing creates a new session autonomously. This suits work whose rhythm is known in advance: a monitor every hour, triage every night, a compliance scan every week.

**Two additions to a familiar bundle.** Most of a deployment is what any session needs. There is an agent and an environment, and there may be files, GitHub repositories, memory stores and vaults. Two fields go on top. `schedule` answers "when does a run begin?" and `initial_events` answers "what sets the run in motion?"

**Writing the schedule.** The object carries a type, a cron `expression` and a `timezone` given as an IANA name:

```json
{"type": "cron", "expression": "0 20 * * 5", "timezone": "America/New_York"}
```

This one means Fridays at 8:00 PM in New York. One minute is the finest granularity, so a job that must run every ten seconds cannot be expressed as a schedule.

**Reading it back.** Creation returns a deployment object whose `id` starts with `depl_`:

```json
{
  "id": "depl_01xyz",
  "status": "active",
  "paused_reason": null,
  "schedule": {
    "type": "cron",
    "expression": "0 20 * * 5",
    "timezone": "America/New_York",
    "last_run_at": null,
    "upcoming_runs_at": ["2026-05-09T00:00:00Z", "2026-05-16T00:00:00Z", "2026-05-23T00:00:00Z"]
  }
}
```

`upcoming_runs_at` lists the next fire times and is the field that shows whether the expression parsed as intended. Midnight UTC on 9 May 2026 is 8:00 PM on Friday 8 May in New York, which matches the plan. Actual execution is jittered by up to 15% of the interval between runs (at least 5 seconds, at most 9 minutes), so a run can begin after the listed time.